A storm knocks out the internet at Fatima's home office, and her phone loses touch with Claude Code on her computer. When she checks the machine, Claude Code is still running with no failure on screen.

What she does next depends on how she started Remote Control, the feature that connects the Claude mobile app or claude.ai/code to a local Claude Code session. If it is an interactive session that is running and shows no failure, she doesn't need to act: it reconnects by itself once the machine is awake and online. If she started a server with `claude remote-control`, a long outage ends differently. In server mode, when the machine is awake but can't reach the network, Claude Code gives up after roughly 10 minutes and the `claude remote-control` process exits. She then has to restart the server.